The office administrator for a landscaping design firm handles billing and also records costs such as plants and fuel. Before relying on Claude for month-end work, he wants to know whether both sides of the job are covered.

The Harvest plugin for Claude lists tools for each. The four invoice tools are:

```
create_invoice
create_invoice_from_tracked_time
get_invoice
list_invoices
```

The four expense tools are:

```
create_expense
get_expense
list_expenses
list_expense_categories
```

Two of the invoice tools create invoices, and `create_invoice_from_tracked_time` is the one named for billing tracked work, which matches the listing's example request "invoice the tracked time on the rebrand project". What the administrator can see or change still depends on his Harvest role and permissions, including any money figure that his role hides.